A QA engineer has a test rig that writes screenshots to a folder, and he asks Claude Code to look at two of them. Both fail with `Unable to resize image`, but the wording differs and so does the remedy.

For the first file, the message says its pixels could not be decoded, because the file may be damaged or use an encoding Claude Code cannot read, and that it is over the API limit. He re-saves that one as a PNG or JPEG and tries again.

For the second, the message says `the file is incomplete, damaged or 0 pixels wide or high`. His rig was still writing that screenshot, so he has Claude Code read it again later. Had the file already been finished, the fix would have been to get a new copy of it.